A coding agent built on the Claude API watches its history size and asks for a summary the moment a limit is crossed. The request is sometimes rejected, and the logs show that this happens right after the assistant asked to run the test suite, before the test output was returned.

The agent uses on-demand compaction (beta `compact-2026-09-04`), where a request with `"compaction": {"type": "summarize"}` has the server summarize the messages sent. The API rejects such a request when its last assistant turn is still waiting on a tool result.

The fix is a matter of order. The agent finishes running the tests and sends the tool results first. It can then compact using exactly the `messages` of that request, since the tool call in them has its result. The size check can still fire at any time, provided the compaction request waits for pending results.